**`disableAutoUpdates` and downloaded updates**

`disableAutoUpdates` stops Claude Desktop from downloading new updates, but an update already downloaded still installs. That limit mattered after v4.23118.0 (2026-11-05), which made downloaded updates install sooner on macOS and Windows in third-party deployments. Claude restarted by itself once ten minutes passed with no Claude window in use and no task running.